**Getting changes into a fresh agent session**

Moving from modified code to a new agent session takes five ordered steps. When CDK stack resources have changed, `make deploy-infra` goes first. Next, the Docker image is built and pushed to ECR. If runtime environment variables differ, `make update-runtime-env` can be run. Then `make reset` clears agent state for a fresh run. Finally a session starts through `make launch`, or the issue-poller workflow, which finds approved GitHub issues, triggers one. CLAUDE.md in `anthropics/riv2025-long-horizon-coding-agent-demo`, the unmaintained AWS re:Invent 2025 demo, calls this the full deployment sequence.